# Team announcement: what Ruby developers must change for Claude API version 2026-10-21

All Ruby services are moving to the Anthropic Ruby SDK release that uses Claude API version `2026-10-21`. Please check your code for three things.

**1. Legacy Text Completions calls.** The Ruby SDK drops this API, as do the TypeScript, Go and Java SDKs and the `ant` CLI. Newer models and features don't support it. Rewrite those calls against the Messages API.

**2. `compaction_control:` on the tool runner.** Compaction is the summarizing of a conversation. This client-side option began raising an `ArgumentError` in v1.74.0, and the new release removes it. To compact at a token threshold, use server-side compaction, which is a beta:

```ruby
runner = client.beta.messages.tool_runner(
  # ...
  betas: ["compact-2026-01-12"],
  context_management: {
    edits: [{type: :compact_20260112, trigger: {type: :input_tokens, value: 100_000}}]
  }
)
```

Keep `value` at 50,000 or above. A service that should pick its own moment can call `#compact_before_next_turn` on the runner instead of setting a threshold. Our TypeScript colleagues have `runner.compactBeforeNextTurn()` for the same purpose.

**3. `betas:` on Models calls.** Search for this one by hand, because Ruby won't raise. `client.models.list` and `client.models.retrieve` let the keyword pass without an error, but they stop setting the `anthropic-beta` header.

```ruby
# Before
page = client.models.list(betas: [beta])

# After
page = client.beta.models.list(betas: [beta])
```

The beta methods return `Anthropic::Beta::BetaModelInfo`, so also review any code that expects `Anthropic::ModelInfo`.